**Questions a product manager asks about Claude on Apple platforms**

*Is there a model we can pick to avoid the beta label?*
No. Apple Foundation Models support, delivered by the Claude for Foundation Models Swift package, is in beta for every Claude model. It is offered on the Claude API by way of the Messages API, and all models there carry the same beta status. The package targets the server-side language model API from the OS 27 betas, and its APIs might change during the beta.

*Does the app get everything the Messages API offers?*
It gets what Apple's Foundation Models provider protocol can represent. Among the things left out are beta headers, token counting, the Files API, batch processing, stop sequences, and controls for prompt caching. That list names examples and is not exhaustive: any feature that Apple's protocol cannot represent is unavailable.

*Does that mean no prompt caching?*
Caching happens, because the package applies it automatically. What engineers lack is the tuning: they can set neither the cache's TTL (how long a cached prompt lives) nor the position of cache breakpoints (the markers that say where the cached part of a prompt ends).

*Under what license do we take the dependency?*
Apache 2.0.

*Can our engineers send Anthropic a patch?*
Not while the beta lasts, because pull requests from outside contributors are not being accepted in that period. Bug reports are welcome, and they go in as GitHub issues.

*Where do we go if a feature we need is excluded?*
The package is not a general-purpose Messages API client. Anthropic's Client SDKs give direct Messages API access in other languages.